Credentials for the Claude Agent SDK reach the `simple-chatapp` demo through an environment variable, and the name of that variable is `ANTHROPIC_API_KEY`. Apart from setting it, the only other prerequisite is a Node.js runtime at version 18 or newer. A machine with those two things meets the requirements of the Simple Chat App, the React and Express chat demo in the anthropics/claude-agent-sdk-demos repository.